Relation scoring in the knowledge graph evaluation of Anthropic's claude-cookbooks repository looks only at endpoints. A relation is a true positive when both endpoints, after canonicalization (lowercasing and mapping known name variants), match a gold (source, target) pair. The predicate, the wording that labels the link, is ignored. "Commanded" and "was commander of" therefore both count, but a semantically wrong predicate like "destroyed" between the same two entities would count as well.